**I've used DevExpress's GridControl for years, mostly with banded and tile views. Which views does the grid skill in the Dx Winforms plugin cover, and is there anything for parent-child data?**

Your usual views are included. The devexpress-winforms-data-grid skill belongs to Dx Winforms, DevExpress's plugin in the Claude marketplace, and covers the DevExpress WinForms Data Grid, meaning GridControl together with seven views: GridView, BandedGridView, AdvBandedGridView, CardView, LayoutView, TileView and WinExplorerView. For hierarchical data, the same skill also takes in the TreeList control, so GridControl and TreeList are both handled by devexpress-winforms-data-grid.